# Worked example: a claude.ai user asks QuickDesign for a video

A user has connected QuickDesign to claude.ai through its MCP (Model Context Protocol) server and types, "Make me a short product video." The quickdesign skill in the anthropics/claude-plugins-community repository prescribes three steps for Claude.

**First, confirm the request.** Claude checks what the user wants made.

**Second, state the limit.** Generation is currently CLI-only, as is anything else that uses credits. The paid MCP tools, among them `quickdesign_image_generate`, `_video_generate` and `_ad_creator_generate`, belong to Phase 2 of the rollout and are deferred until the OAuth path is stable. The skill tells Claude not to promise them to MCP-on-web users yet.

**Third, offer the alternatives.** The user can open a Claude Code session if they have it, wait for Phase 2 if they prefer to keep using claude.ai, or install the command-line tool and run it locally:

```bash
npm install -g @quickdesign/cli
quickdesign init
```

Suppose the user asks whether installing the CLI means dropping the connector. It does not. The skill's reference says both paths hit the same BFF (its name for the shared backend service) with the same identity and the same credit pool, and surface mostly the same tools, so both can be connected.

Suppose the next question is what the video would cost. The skill's MCP tool table lists `quickdesign_calculate_cost`, which computes the exact credit cost for a model plus params, and `quickdesign_models`, which lists active AI models with categories and cost shape. Both cost 0, and both are labelled "(Phase 2)". So are `quickdesign_design_list`, for the user's saved designs, and `quickdesign_brand_scrape`, a Brand DNA scrape of colors, fonts and logo.